**When the automatic import runs**

The automatic import of earlier third-party sessions in Claude Desktop on third-party (3P) is a one-time operation per computer. It starts in the background shortly after the app launches, and the copied chats, tasks, and Code sessions then appear in the sidebar. Because it copies rather than moves, the original sessions from the earlier configuration remain where they were. Any session that you already imported under the new configuration is skipped.